**Q: Our lab is on a Claude Team plan. Where do we click to turn on the bioRxiv connector?**

The steps for the bioRxiv connector, which gives Claude access to bioRxiv and medRxiv preprints, depend on your role. On Team and Enterprise plans, an organization Owner adds it this way:

1. Go to Admin settings > Connectors.
2. Click "Browse connectors".
3. Click "bioRxiv".
4. Click "Add to your team".

An individual Claude user follows a shorter path:

1. Go to Settings > Connectors.
2. Find "bioRxiv".
3. Click "Connect".